**Virtual Microphone and Virtual Video Source Compared (Zoom Video SDK, Linux)**

Raw data injection, which means feeding custom audio or video into a session through virtual devices, is one of the features that the Zoom plugin's Video SDK Linux guide covers with its pattern of helper, delegate and subscription. The plugin is a partner-built Claude plugin in Anthropic's knowledge-work-plugins repository. The guide's other listed features are video subscription, audio processing, screen sharing, raw data capture, recording, live streaming, transcription, commands and chat.

Both virtual devices are classes that implement an SDK interface. Each is handed a sender object when it is initialized, keeps the pointer for sending, and clears it when uninitialized. The names and arguments differ.

| Role | Virtual microphone | Virtual video source |
|---|---|---|
| Interface | `IZoomVideoSDKVirtualAudioMic` | `IZoomVideoSDKVideoSource` |
| Initialization | `onMicInitialize` | `onInitialize` |
| Sender type stored | `IZoomVideoSDKAudioSender*` | `IZoomVideoSDKVideoSender*` |
| Start sending frames | `onMicStartSend()` | `onStartSend()` |
| Stop sending | `onMicStopSend()` | `onStopSend()` |
| Resolution change | none shown | `onPropertyChange` |
| Reset sender to `nullptr` | `onMicUninitialized()` | `onUninitialized()` |

Initialization is where the signatures diverge most. The microphone callback takes only the sender. The video callback also takes a vector of `VideoSourceCapability` values and a suggested capability passed by reference:

```cpp
// Virtual microphone
virtual void onMicInitialize(IZoomVideoSDKAudioSender* sender) override {
    audio_sender_ = sender;  // Store for sending
}

// Virtual video source
virtual void onInitialize(IZoomVideoSDKVideoSender* sender,
                         IVideoSDKVector<VideoSourceCapability>* caps,
                         VideoSourceCapability& suggest) override {
    video_sender_ = sender;  // Store for sending
}
```

In the guide's example classes, `audio_sender_` and `video_sender_` are private members that start as `nullptr`. All four microphone callbacks carry the `onMic` prefix, and the video callbacks have no device prefix.